**How much room is left after the prompt? The API can answer**

Working out the space left in Claude's context window would normally mean counting input tokens before each call. On the Claude Messages API that step can be dropped. The application asks for a generous `max_tokens`, lets generation run, and inspects why it ended. When the output used all the room that the input left, `stop_reason` comes back as `model_context_window_exceeded`, and the reply is cut short. With Resumable Messages (beta) enabled, that feature's own steps apply to this outcome.

```python
response = client.beta.messages.create(
    model="claude-opus-5-6",
    messages=[{"role": "user", "content": prompt}],
    max_tokens=20000,
)
filled_window = response.stop_reason == "model_context_window_exceeded"
```